**Evaluation notes: which file chores fall to our team?**

Our platform group is assessing self-hosted Claude Managed Agents. An agent keeps its files in the working directory of its sandbox, and these notes record what we would have to do about that directory in three setups.

**Step zero: access.** The product is available on request, and the request goes to our Anthropic account team. A colleague whose Claude Console organization already has access skips the request: they sign in to the Claude Console and switch to that organization.

**Option 1: a worker that we start.** Our code does the delivery and the pickup. Inputs have to be in the working directory before the message is sent, so the copy step comes ahead of the send step. Outputs are read from the same directory afterward.

**Option 2: a container that we start for each session.** Our code stages that session's files in a directory and mounts the directory as the container's working directory. Collection happens once the container has exited.

**Option 3: Kubernetes.** The working directory is `/workspace`, on a volume that belongs to one session. Inputs arrive as Git repositories attached to the session or through the Files API. Our remaining job is retention: a volume stays until its session ends or passes an idle limit, and we are the ones who set that limit.

**Summary of duties.**

- Worker: copy in before the message, read out after.
- Container per session: stage, mount, collect on exit.
- Kubernetes: attach inputs, choose an idle limit for volumes.